**Q: What do incoming teammate messages actually look like to an agent in the Claude Cookbook latency multi-agent recipe?**

`Hub.drain(name)` produces that text. In the Python recipe "Multi-agent teams under latency pressure and budgets", the `Hub` is the run's shared state, and `drain` empties the named agent's inbox, resets its event, and wraps each message in an `agent-message` tag that names the sender. All of them sit under the header `[Messages received while you were working:]`. An empty inbox yields an empty string.

```python
def drain(self, name: str) -> str:
    msgs, self.inbox[name] = self.inbox[name], []
    self.event[name] = asyncio.Event()
    if not msgs:
        return ""
    body = "\n".join(
        f'<agent-message from="{m["from"]}">\n{m["content"]}\n</agent-message>' for m in msgs
    )
    return f"\n\n[Messages received while you were working:]\n{body}"
```